**I heard Miro got nearly all influencer content out within two days after adopting Claude Cowork. Accurate?**

Yes, according to Nicole Judson, Miro's Influencer Marketing Manager. She reported that at the Canvas 2025 event, 64% of influencer content was live within 48 hours. Across Miro's three Canvas 2026 events, after implementing Claude Cowork, the average was 99%. In her words, "Cowork was central to making review fast enough to hit that window." Judson added that she was also on the ground with influencers and managing logistics at each event, and that keeping up with review volume at that pace without Cowork would have been a serious lift.